A maintenance planner knows press 4 has been dead since yesterday, but the technician's note only says "not running, see Dave". She worries that a morning report which searches for words like "seized" or "jam" will miss it when it lists the machines to lock out.

The morning-plant-pulse skill in Anthropic's Claude for Manufacturing plugin covers this case. Its compute engine, the Python script `pulse_compute.py`, writes `pulse_model.json`, and the `lockout` key there holds two sets of machines. The `assets` list comes from wording such as *seized*. Because the wording of plant records varies too much to rely on, one more line, `down`, names every other machine that is down, whatever its records say. A press with an open stop in the newest export lands on `down` without any keyword. The lockout content leads the page and the reply on every run.